**`anthropic[bedrock]`, `[vertex]`, `[aiohttp]` and the lockfile**

`anthropic[bedrock]`, `anthropic[vertex]` and `anthropic[aiohttp]` are extras, the bracketed options on the `anthropic` Python SDK requirement. A bump to 1.x keeps them as written and alters only the version specifier:

```
anthropic[vertex]>=1,<2
```

The lockfile does need attention after that edit. It is regenerated using whichever tool the project already relies on, for example `uv lock`, `poetry lock`, `pip-compile` or `pipenv lock`.